**Writing a parser for agent deployment and session events from `GET /v1/compliance/activities`. Which common fields can I count on, and which need null checks?**

Count on `actor`: it is required on all platform agent deployment and agent session activities in this Claude API compliance feed. It is a union, so handle several shapes, including `APIActor`, `UserActor`, `UnauthenticatedUserActor` and nine more.

The other shared fields may be missing. `id` and `created_at` are optional strings. `organization_id` and `organization_uuid` are optional as well and can also be null, so test those two for both absence and null. Each activity also has its own required identifier: `deployment_id` on deployment events and `session_id` on session events.